An operations manager at a translation agency is writing a staff handout about the models her team uses: Claude Opus 5, Claude Sonnet 5 and Claude Fable 5. To save space, she plans one line saying that all the "5" models know the world up to the same month.

That line would be wrong. A knowledge cutoff is the date up to which a Claude model's training data extends, and models with the same version number can have different cutoffs. Claude Opus 5 was trained on data up until May 2026, while Claude Sonnet 5 and Claude Fable 5 were trained on data up until January 2026. An event in March 2026 comes before the Claude Opus 5 cutoff but after the other two. Her handout should give the date beside each full model name and warn that each model may not have accurate information about later events.